Accommodation planning can be grounded in factual, real-time data combined with the opinions of other travelers. Providing that grounding is what one Claude marketplace listing calls its tool's primary function. The tool making this claim about itself is the Tripadvisor plugin, a server that lets Claude query Tripadvisor hotels data.